In the Gradle file of a marina's berth reservation backend, a pull request swaps one Anthropic dependency for another with a longer name. Its author wants ready-made functions that turn a local tide-table server's tools into something Claude can call, and he took the new artifact for a replacement. The backend runs on Java 8.

Both points need fixing. The client-side MCP helpers, which convert Model Context Protocol (MCP) types to Claude API types, live in the separate `anthropic-java-mcp` artifact. It goes alongside the base `anthropic-java` dependency, never in place of it:

```kotlin
implementation("com.anthropic:anthropic-java:3.27.0")
implementation("com.anthropic:anthropic-java-mcp:3.27.0")
```

Maven projects declare the same two artifacts with group `com.anthropic` and version `3.27.0`. The runtime is the second issue: the base Anthropic Java SDK supports Java 8, whereas `anthropic-java-mcp` requires Java 17 or later. The marina's backend has to move to Java 17 or later before it can use the helpers.